**`client.beta.agents.versions.list`**

`client.beta.agents.versions.list(AGENT_ID)` is the Anthropic Python SDK call that returns every version of a Managed Agents agent. It takes the agent's ID, which stays the same across versions. An agent starts at version 1 when it is created, and each `agents.update` adds another immutable version, so the list covers the original and all later updates.

```python
versions = client.beta.agents.versions.list(AGENT_ID)
```